A veterinary clinic chain wants its receptionists to adjust the reply mode in their Slack channels but never to turn Claude off or alter the guest policy. The developer expects to build a permission layer for this.

Claude Tag read-only mode already draws that line. With it on, manual changes in claude.ai and Slack get these results:

| Setting | Manual change |
| --- | --- |
| `enabled` (whether Claude is on) | Refused |
| `guest_policy` (guest policy) | Refused |
| `reply_mode` (reply mode) | Allowed |

The rules hold for channels, group direct messages, workspaces, and the Slack defaults, which are Claude Tag's **Slack** page in claude.ai. Organization owners are refused too. A manual `reply_mode` edit can replace a value set earlier through the Claude Tag API, which is in beta and limited to Claude Enterprise organizations.